Plants capture carbon from the air, and that carbon remains in farm and forest leftovers such as corn stover and wildfire mitigation thinnings. One way to remove it from the atmosphere is to turn those residues into stable, carbon-rich bio-oil with specialized fast pyrolysis machines and then store the oil permanently underground, in wells that the Environmental Protection Agency oversees. This is the method of Charm Industrial, a carbon removal company profiled in an Anthropic customer case study.